Can an app that sends no client assertion still make a pushed authorization request when signing people in with Claude? It can, and it can make a standard authorization request as well. In this beta feature, such an app supplies `client_id` and none of the other client authentication parameters. The name for this client type is a public client.